Students using a history study-guide app sometimes receive an essay outline that covers the causes of a war and never reaches its aftermath. The product team debates whether to warn them or finish the job.

Both are valid on the Claude Messages API. The `stop_reason` field reveals two kinds of cutoff: `max_tokens` means the reply reached the request's token limit, and `model_context_window_exceeded` means it filled the model's context window. The second value can be returned on Claude 4.5 and later models; earlier models need the `model-context-window-exceeded-2025-08-26` beta header.

One option is to append a notice to the text so the student knows the outline is incomplete. The other is to continue generating from where the response left off. If the request enables Resumable Messages (beta), follow that feature's steps for these two values instead.